An organization budgeting for its Claude subscription needs to account for taxes separately from the estimate shown on its Billing page, because that estimate is a pre-tax number. On a Claude Team plan, the figure is labeled "Projected total," and applicable taxes are not counted in it. How taxes are handled depends on the customer's region.